Working with a team's own processes, data and internal knowledge, with no handoff to a developer, is what one Claude Marketplace listing says its product allows. The reason it gives is that the reasoning inside each app is powered by Claude. The product is Base44, an app-building platform, and by the listing's account this holds for every app made on it.